`CitationPageLocation` and its sibling types in the Claude API C# SDK each correspond to one kind of cited input. A citation is a reference from Claude's response text to material supplied in the request. `CitationPageLocation` is the type for PDFs, `CitationCharLocation` for plain text documents, `CitationContentBlockLocation` for custom content documents, and `CitationsSearchResultLocation` for `search_result` blocks. The snippet below labels one citation by its origin.

```csharp
string origin = citation.Value switch
{
    CitationPageLocation => "PDF",
    CitationCharLocation => "plain text document",
    CitationContentBlockLocation => "custom content document",
    CitationsSearchResultLocation => "search_result block",
    _ => "other",
};
```